Finding the right thinking configuration for a given Claude model, or how thinking and the effort parameter relate, leads to `thinking.md`, Claude Platform's general thinking page. Claude Opus 5.6 examples, setup steps and effort levels lead to `adaptive-thinking.md`, the adaptive thinking page. The rules for `budget_tokens`, along with related parameters and usage examples, lead to `extended-thinking.md`, the extended thinking page. All three addresses begin with `https://platform.claude.com/docs/en/build-with-claude/`.